**Switching advisor access and thread spawning on or off**

Turning advisor consultation or session-thread spawning on or off for a Claude Managed Agents agent is done with a nested object in the Anthropic Terraform provider. A configuration writes an optional `enabled` block for on, or an optional `disabled` block for off. For the advisor, `enabled` can carry a `model`, a Claude model id that must be permitted as an advisor for the agent's model. This pattern applies to the `advisor` and `subagents` settings of `multiagent.multiagent_20261001` in `anthropic_beta_agent`.

```terraform
multiagent = {
  multiagent_20261001 = {
    advisor   = { enabled = { model = var.advisor_model } }
    subagents = { disabled = {} }
  }
}
```